The pre-submission checklist in the Zoom plugin's Marketplace Publishing & ISV Guide (partner-built, in Anthropic's knowledge-work-plugins GitHub repository) lists things to confirm before a Zoom App Marketplace review. Six of its items concern the app's listing:

- All required scopes have descriptions.
- The privacy policy URL is valid and accessible.
- The terms of service URL is valid.
- A support email or URL is configured.
- The app description is clear and accurate.
- Screenshots show actual app functionality.